Adequacy decisions, Standard Contractual Clauses (SCC) versions and required supplementary measures do not stay fixed: new Commission decisions, court rulings and regulator guidance change them. For that reason, international transfer research during a Data Processing Agreement review is supposed to rest on pinpoint cites to primary sources such as a regulation, Commission decision, regulator guidance or controlling case law, checked for currency, with any uncertainty flagged so an attorney can verify it. Claude receives these instructions from the `dpa-review` skill in Anthropic's claude-for-legal repository.